# Walkthrough: a quoting tool on Claude Sonnet 5.6

A print shop's quoting tool uses the Claude API and Claude Sonnet 5.6, a model with preserved thinking, on which edits to previously sent content can invalidate later reasoning. The tool has two kinds of instruction to deliver, and they go to different places.

**Number-only answers.** The interface needs a bare figure for some questions. Claude Sonnet 5.6 might miscalculate when asked for only a number, unless the instruction comes before the question in the user message. The tool orders the text accordingly:

```json
{
  "role": "user",
  "content": [
    { "type": "text", "text": "Reply with only a number. What do 340 flyers cost at 0.12 each?" }
  ]
}
```

**House rules.** The shop's rules live in a file that only the operator controls, which makes a system message an acceptable home for it. The file is loaded once, and each updated version is appended. A `role: "system"` message is available only on models that accept system messages, so confirm this for any model the tool runs on. Claude attributes such a message to the operator, and the top-level system prompt stays the same across requests.

**Timing an update.** Suppose the rules change just after Claude has delivered a quote. Claude's turn is last, so the tool waits. Once the customer's next message is in place, the system message is added after it. A user message consisting of tool results would serve equally well. Breaking the placement rules earns a 400 error.

**Customer files.** When a customer supplies their own specification sheet and expects Claude to follow it, that text can go in a user message.